Consent request letters and novation agreements needed after a deal closes have to come from somewhere other than the integration tracker. Two producers are named for them: the written-consent skill, or outside counsel. That allocation is stated by the integration-management skill in Anthropic's corporate-legal plugin (claude-for-legal repository), which counts drafting these documents among the tasks it does not perform.